**Q: Checking my understanding of Zoom's iOS Meeting SDK setup: `ZOOM_ZAK` comes into play when someone starts the meeting as host, correct? And how do I get one?**

Correct. The partner-built Zoom plugin in Anthropic's anthropics/knowledge-work-plugins repository describes `ZOOM_ZAK` in its iOS Meeting SDK reference as the host authorization token and lists its requirement as "Host start", so it is needed when starting a meeting as host.

You obtain it through the Zoom REST API token flow. That differs from `ZOOM_SDK_KEY` and `ZOOM_SDK_SECRET`, which are found under App Credentials for the Meeting SDK app in Zoom Marketplace. Starting a meeting also takes `ZOOM_MEETING_NUMBER`, the meeting identifier, which the reference requires for both joining and starting.